**Duplicates in a vault, matches across vaults**

Whether two credentials for one MCP server end up in the same vault or in different vaults, Claude Managed Agents applies its usual rules for MCP credentials. Those rules don't change when one of the matching entries lets the agent authenticate under its own identity. Such an entry is a `wag` credential, from the beta workload authorization grants feature.